**asset-comps on ClinicalTrials.gov results**

The asset-comps skill in Anthropic's anthropics/life-sciences repository notes that ClinicalTrials.gov often has no results posted for a trial even when a paper or abstract exists. For that reason, its Research phase tells Claude to search PubMed, conference abstracts and sponsor press releases as well before concluding that a trial's results are not public.